Bundle Domains, the name that the Claude Tag API reference gives to a Bundle's allow and block entries, act on traffic that passes through Agent Proxy and on nothing else. This limit matters most in an environment that you host. There, a domain entry takes effect only when the environment's sessions send their requests through an Agent Proxy, for example one that you run yourself as described under Self-hosted Agent Proxy in the Claude Code documentation. The Claude Tag API that manages these entries is in beta and open only to Claude Enterprise organizations.